**"This model requires a data retention setting" in Claude for M365**

"This model requires a data retention setting" is an error in Claude for M365, the Claude add-ins for Excel, PowerPoint, Word, and Outlook, when they connect through a third-party platform. It means the provider refused the selected model because of the account's data retention setting. On Amazon Bedrock, that setting is named the data retention mode. On Google Cloud Vertex AI, it is named data sharing. There are two fixes: pick a different model in the model menu, or change the setting with the provider.